**Merging organizations comes before SSO**

Merging organizations is one example of a prerequisite step that may need to be finished before an administrator configures single sign-on (SSO) for Claude. Two other pieces of groundwork belong at the same stage: learning how parent organizations work and deciding on a setup path. This review is part of the first step of SSO setup for Team plans, Enterprise plans and Claude Console organizations, ahead of verifying any domain.